**Rovo CLI: which model?**

Claude. Anthropic's case study of Atlassian states that Claude powers Rovo CLI, which Atlassian treats as its primary AI experience for developers. It is one of several Rovo products in which Claude appears. The others are Rovo Chat, the in-app assistant, where Claude is one of the models; Rovo Max, an early-access mode of Rovo Chat; and Rovo Studio, the low-code/no-code tool for agents and automations, which uses a variety of models including Claude.